**`docs/community/working-groups/` and `docs/community/interest-groups/`**

These two directories in the `modelcontextprotocol/modelcontextprotocol` GitHub repository hold the charters of Model Context Protocol (MCP) groups. A charter records a group's mission, scope, leadership, membership and operations, and each one is an `.mdx` file whose location depends on the kind of group:

```
docs/community/working-groups/<name>.mdx
docs/community/interest-groups/<name>.mdx
```

The first path is for a working group and the second is for an interest group, with `<name>` standing for the group's name.